Sandboxed execution, in which an agent runs in a container with restricted capabilities, "should be considered mandatory rather than aspirational" for agents that process web content, documents or any other untrusted input, according to Anthropic's guide "Zero Trust for AI agents". The stated reason is containment: a sandbox constrains what a compromised agent can reach, and it does so even within the agent's own identity boundary.